`token_lifetime_seconds` is a field on an Anthropic federation rule that sets how long the Anthropic access token returned by a Workload Identity Federation exchange lasts. It does not describe the Microsoft Entra token that an Azure workload presents. The Anthropic SDK refreshes the access token on its own, so the workload keeps calling the Claude API without refresh code for it. An example value is 600 seconds:

```json
{ "token_lifetime_seconds": 600 }
```